Token counts stay the same whether or not nested web fetch blocks are returned after a completed code execution call. The reason is that the code's output is what Claude reads; the nested `server_tool_use` and result blocks are not. A developer looking to cut token usage on the Claude API therefore gains nothing from `"response_inclusion": "excluded"`, the setting in `web_fetch_20260318` and later that only trims those blocks from the response.